**Projects for recurring work in Claude Cowork**

A project in Claude Cowork can be created from a working folder, the folder on your machine that Claude reads from and writes to once you grant access in the Claude desktop app. Making one keeps the sources and the instructions attached. It suits work that comes back regularly, such as tracking the same competitor every quarter with its pricing page, its datasheet, your positioning doc and the previous comparison deck.